**Where a group member's `user_id` is accepted and matched**

`user_id`, the `user_...` identifier on a Claude Compliance API group member record, needs no conversion before reuse.

| Target | How it applies |
| --- | --- |
| Activity Feed, chat list, remote session list | Accepted as is |
| Local session objects | Equals `user.id` |
| User-owned remote session objects | Equals `user.id` |
| Agent-owned remote sessions | Compare with `started_by_user.id` |

The last row has a limit: `started_by_user.id` carries a human's ID only when one is recorded.